**Q: I already have single-agent-loop-kit as a git checkout. Can I skip the `git init` step in the support-desk runbook?**

Yes. The support-desk runbook in anthropics/single-agent-loop-kit says to skip that step if the kit is already a git checkout. Otherwise, you make the `examples/support-desk` folder a git repository by running this inside it:

```bash
git init && git add -A && git commit -m "Starting point"
```

The purpose is to give the runbook's code change a branch you can throw away. That change is the fold of one subagent of the Tamberwick Home support agent, and the runbook's prompt asks Claude Code to fold the `returns` subagent on a new git branch.